# Worked example: a standing alert watch with Claude Tag

An operations team runs its monitors in Datadog. Each monitor is an automated check that fires an alert when a metric crosses a threshold, and the alerts arrive in a Slack channel that already has its required Monitoring connection. The team wants diagnosis to begin before an engineer asks for it.

Claude Tag fits this need. It watches dashboards and alert channels for operations and on-call teams, through scheduled checks or by investigating alerts, and lets the team see one line per issue.

## The setup

The on-call lead sets up a routine by posting this message in the alert channel:

```text
@Claude every two hours, check the alerting dashboard against its last state. For anything new, post when it started, what changed around then, and what to look at first.
```

The first sentence defines a scheduled comparison with the dashboard's last known state. The second tells Claude to investigate any change and lists what to report.

## What happens next

- **A check finds the dashboard as it was.** Claude posts nothing, because this routine speaks only when something changed.
- **A later check finds a new alert.** Claude investigates and posts when it started, what changed around that time, and what to look at first.

## Building out the channel

For the rest of its on-call setup, the team turns to the On-call kit at github.com/anthropics/oncall-kit, which contains reference playbooks, templates and guided setup for an on-call channel.